**Why a member's Claude Academy course may be absent from an organization's list**

Suppose a member enrolled in a Claude Academy course while signed in to a different organization. That enrollment usually counts toward the other organization, because the sign-in at enrollment time normally decides where it belongs. Enrollments of people who are no longer members are left out as well. Both rules shape the output of the Claude API's beta List Academy Enrollments endpoint, `GET /v1/organizations/academy/enrollments`, which covers only current members' enrollments that count toward the organization. It works for Claude Enterprise organizations, excluding any with HIPAA readiness enabled, and not for Claude Platform (Claude Console) organizations.